**Q: I'm looking for dose modifications in the output of the anthropics/healthcare Clinical Trial Protocol skill. They should be in `02_protocol_foundation.md` with the study design, right?**

No, they are in the next file. In the Clinical Trial Protocol skill, step 2, called Foundation, writes protocol sections 1-6 to `02_protocol_foundation.md`. Those sections cover the summary, objectives, design and population. Step 3, called Intervention, writes sections 7-8 to `03_protocol_intervention.md`, and those two cover administration and dose modifications. The design is therefore in the foundation file, while the dosing changes are in the intervention file. Both sets of sections end up in `protocol_complete.md` once step 5, Concatenate, combines all sections into the final protocol.